The tool type `agent_toolset_20260401` goes in an agent's `tools` list in Claude Managed Agents (beta) and switches on the prebuilt agent tools: bash, file operations, web search, and more. In the Python SDK the entry looks like this:

```python
tools=[{"type": "agent_toolset_20260401"}]
```

An agent should be given only the tools it needs. For a job that never touches the web, such as producing a short script, that means disabling web search and web fetch.